Marcus maintains the capacity dashboard for a logistics company and wants a panel showing where Claude requests were processed. His draft has two slices, but a test response includes a row with no region.

The relevant feature is the `inference_geo` dimension of the Claude API's Get Token Usage By Dimension endpoint (beta; `read:analytics` or Admin API key). With `group_by[]=inference_geo`, each row's `group.inference_geo` gives the inference region, `global` or `us`. Without that grouping the field is always null, and on grouped rows it can be null where the region is not set.

To inspect those rows, Marcus can select them with the matching filter and break them out further:

```
GET /v1/organizations/analytics/usage?starting_at=2026-06-01T00:00:00Z&inference_geos[]=not_available&group_by[]=product
```

Note that `not_available` is the filter's spelling. In the response, the same rows read null for `inference_geo`.